## Showing progress while an agent fills in a large tool call

An agent that saves long reports through a tool spends much of each turn producing that tool's arguments. For a Python application on the Claude API to display both the turn and those arguments as they are generated, the loop has to stream and the tool has to opt in. The opt-in is the decorator form `@beta_tool(eager_input_streaming=True)`, which also means that the server stops validating that input. The loop is the beta tool runner, created with `stream=True`:

```python
@beta_tool(eager_input_streaming=True)
def save_report(title: str, body: str):
    ...

for stream in client.beta.messages.tool_runner(..., stream=True):
    for event in stream:
        print(event.type)
```